`customId` is the label that a developer attaches to each request in a Claude Message Batches API batch, and `customId()` reads it back from each result in the Anthropic Java SDK. Results arrive in any order, so this label is the way to pair an answer with its request. Position in the result stream must never be used for matching.

```java
Map<String, MessageBatchIndividualResponse> byId = new HashMap<>();
results.stream().forEach(response -> byId.put(response.customId(), response));
```

Here `results` is the stream returned by `client.messages().batches().resultsStreaming(batch.id())`.